**The `refresh_token` grant in Claude Platform OAuth**

The `refresh_token` grant renews tokens at the Claude Platform OAuth (beta) token endpoint, `https://auth.claude.com/v1/oauth/token`. The request carries the refresh token and the client authentication parameters. Every refresh token works once. For a `billing:attribution` connection, which bills a customer's Claude organization, the request must omit `scope`, and the response contains a new refresh token that replaces the one sent.

```json
{
  "grant_type": "refresh_token",
  "refresh_token": "<current refresh token>",
  "client_id": "<client ID>",
  "client_assertion_type": "urn:ietf:params:oauth:client-assertion-type:jwt-bearer",
  "client_assertion": "<JWT from the identity provider>"
}
```